**Version checklist for Claude apps gateway policies**

Several keys in a gateway managed policy depend on the Claude Code version of the gateway server, of developers' clients, or of both. Consult this table before editing `gateway.yaml`.

| Key | Gateway server | Clients |
| - | - | - |
| `managedMcpServers` | v2.1.259 or later | v2.1.259 or later; earlier clients ignore it |
| `deniedModels`, `availableModelsMatch` | v2.1.299 or later for the gateway's check | v2.1.283 or later; earlier clients ignore both |
| `code` | v2.1.296 or later on every replica | See the Code tab setup conditions for Claude Desktop |

`managedMcpServers` hands each matching developer remote MCP servers, of type `http` or `sse` only, next to those the developer adds.

`deniedModels` and `availableModelsMatch` exclude specific models or versions that the `availableModels` allowlist would let through. A blocked model is dropped from `/v1/models`, and `/v1/messages` rejects it with a `400`.

`code` is the recommended replacement for the legacy `cli` settings key. A gateway older than v2.1.296 refuses to start on it, so switch back to `cli` before any rollback past that version.

Two general points apply beyond the table:

* **Upgrade the gateway before adopting new settings.** It validates policies with the settings schema bundled in its own installed version, so a top-level key from a newer Claude Code release requires a gateway upgrade first. Try the new policy on one client as a smoke test before the rollout.
* **Review matchers if you are coming from before v2.1.232.** Those gateways started despite empty or malformed matcher values. A policy with an empty `email_domain` and no `groups` list matched all authenticated users, and an empty entry in `admin_groups` could grant admin access. Later versions stop at boot instead.